A technology reporter covering banking software wants an example of a company that measured a model upgrade on its own finance tasks. Hebbia, maker of research and diligence software for financial professionals, is one. Its researcher Joe Renner tests new Claude models on a finance benchmark that includes a question-answering and citation-finding test over financial documents and an agent test of open-ended, multi-source analysis. In results reported on July 13, 2026, Claude Fable 5 cleared both tests by the widest margin Renner had measured. It was the biggest accuracy gain Hebbia's research team had recorded. The reporter should attribute the result to Hebbia's own testing, in which each new model is compared head to head with the model it would replace.